The Claude Code Migration Kit is a starter kit for running large-scale language migrations with Claude Code, and it is intended for migrations that are total. Its README defines that condition in these words: "when every file must cross and the old language ends up deleted." A migration that can proceed incrementally, as JavaScript→TypeScript can, mostly falls outside what the kit is for.